**Worked example: reacting to events in a Claude API stream with Python**

Suppose a terminal tool should print a heading when Claude's text begins and then show the text as it arrives. With the Claude API Python SDK, iterating over the stream object yields events, and each event's `type` says what happened.

```python
with client.messages.stream(
    model="claude-opus-5-6",
    max_tokens=64000,
    messages=[{"role": "user", "content": "Analyze this problem"}]
) as stream:
    for event in stream:
        if event.type == "content_block_start":
            if event.content_block.type == "text":
                print("\n[Response:]")
        elif event.type == "content_block_delta":
            if event.delta.type == "text_delta":
                print(event.delta.text, end="", flush=True)
```

A content block is one piece of the message, such as text or a `tool_use` block. The heading belongs on `content_block_start`, because that event fires as a new block begins. The text itself comes through `content_block_delta`, the incremental update sent for each token or chunk.

This tool uses two of the six Claude API stream event types. The other four answer other needs:

- To act when a single block has finished, match `content_block_stop`.
- To read message metadata, match `message_start`, sent once at the beginning.
- To find the `stop_reason` or track token usage, match `message_delta`, which carries message-level updates.
- To know that the entire message is complete, match `message_stop`, sent once at the end.

If only the totals are wanted, `stream.get_final_message()` supplies usage already assembled by the SDK, without event matching.